Developers working with the Zoom Apps SDK commonly ask whether they should use OAuth redirects and how In-Client OAuth works. For both questions, the Zoom plugin for Claude sets out one way to respond: describe In-Client OAuth (PKCE), state which scopes are required, and make clear how it is distinct from the OAuth flows for the REST API. This answer pattern appears under the heading "Auth Confusion" in the plugin's checklist "Forum-Derived Top Questions (Zoom Apps)".